**Turning a string into a Claude request on Bedrock with Rust**

Text reaches Claude in three steps once a Rust client exists. It is wrapped as a user message, placed in request parameters with a model ID and a token limit, and sent with an awaited call from an async function running on Tokio:

```rust
let model = "us.anthropic.claude-opus-4-6-v1";
let question = MessageParam::user("Hello, world");
let params = MessageCreateParams::builder()
    .model(model)
    .max_tokens(256)
    .messages([question])
    .build();
let message = client.messages().create(params).await?;
```

For Claude Opus 4.6 and other models numbered 4.6 or lower, `client` must be built with `.default_header("anthropic-version", "bedrock-2023-05-31")`. Its builder for Amazon Bedrock's `bedrock-runtime` endpoint comes from the Anthropic SDK's `anthropic::platforms::bedrock`.